The Enterprise Admin Console's collector changes which mTLS (mutual TLS) variables a Claude Code session reads. A session that exports telemetry to it uses the HTTP set, `CLAUDE_CODE_CLIENT_CERT`, `CLAUDE_CODE_CLIENT_KEY`, and the optional `CLAUDE_CODE_CLIENT_KEY_PASSPHRASE`, whichever protocol you chose in the console. The gRPC set is ignored for that collector: `OTEL_EXPORTER_OTLP_CLIENT_KEY`, `OTEL_EXPORTER_OTLP_CLIENT_CERTIFICATE`, the per-signal variants, and `OTEL_EXPORTER_OTLP_CERTIFICATE`. If the collector uses a private certificate authority, set `NODE_EXTRA_CA_CERTS` to trust it.